`platformSettings` is a top-level query in the TRES MCP GraphQL API that reads per-platform configuration. It returns only platforms or accounts with explicit overrides, so platforms running entirely on defaults do not appear. Each entry under `results` carries `settingsId`, `platform`, `internalAccountId` and a nested `platformSettings` object, whose full field list comes from `introspect("PlatformSettingsObjectType")`.

```graphql
query {
  platformSettings(platform: ETHEREUM) {
    results {
      settingsId
      platform
      internalAccountId
      platformSettings {
        commitStrategy
        calculateBalanceDiff
        minLastSyncedAt
        maxToDate
      }
    }
  }
}
```